Priya, a backend developer, noted the ID of a Claude Code conversation before lunch. She has since opened a new terminal in her home folder and assumes that she has to find the original directory before she can pick the work up again.

She can stay where she is. A Claude Code session is a saved conversation tied to a project directory, and `claude --resume <session-id>` works from any directory:

```bash
claude --resume <session-id>
```

Claude Code checks the current project directory and its git worktrees first, and then searches every other project on the machine. This lookup covers sessions that started somewhere else, as well as sessions moved with `/cd`, which relocates a session into the new directory's project storage. The search across other projects succeeds only when exactly one of them holds a transcript with messages for that ID.